A café owner wants an AI agent to make a poster for a weekend event. Her worry is that she will get back a single picture in which she cannot change the date or move the headline without starting over. She needs a design whose parts stay editable.

CoDesign, listed as "Codesign" among the plugins in the Claude marketplace on claude.com, addresses that need. Its listing says it gives AI agents like Claude Code, Codex and PI "a real design engine for genuine, editable designs, not flat images." The distinction matters for her case, because a flat image is what she wanted to avoid. To get the plugin, she opens its marketplace page and uses the "Add to Claude" link, which opens in a new tab.